The `tools` parameter, `tool_use` blocks and `tool_result` blocks each add tokens to tool use traffic on the Claude API. The `tools` parameter contributes tool names, descriptions and schemas. A `tool_use` content block, which holds Claude's structured call to a tool, counts in both API requests and API responses. A `tool_result` content block, which carries the outcome of a call back to Claude, counts in API requests.